`networking` is the network policy field of a `cloud` environment config in the Claude API (beta, `POST /v1/environments`). It comes in two types. `{"type": "unrestricted"}` grants unrestricted network access and has no other fields. `{"type": "limited"}` grants limited access that three optional fields adjust: `allowed_hosts` for reachable domains, `allow_mcp_servers` for the agent's MCP server endpoints, and `allow_package_managers` for public package registries.

```json
"networking": {
  "type": "limited",
  "allowed_hosts": ["api.example.com"],
  "allow_mcp_servers": false,
  "allow_package_managers": true
}
```